Converting questions to SQL needs data to query, so the Claude Cookbook's Text to SQL guide (September 23, 2024) models a small company in SQLite. Each employee row has `id`, `name`, `age`, `department_id`, `salary` and `hire_date`. Each department row has `id`, `name` and `location`. A foreign key in the `employees` table links it to the `departments` table:

```sql
FOREIGN KEY (department_id) REFERENCES departments (id)
```

The guide uses this two-table test database throughout, and its Python code names the file path in a constant:

```python
DATABASE_PATH = "data/data.db"
```